A Zoom Meeting SDK report that mentions "Joining meeting timeout", "organization disabled access", "SharedArrayBuffer" or "gallery view" is treated as a web environment symptom. One that mentions "Invalid signature", "signature expired" or "invalid parameter" is treated as a signature/auth symptom. These groupings are set out in "Meeting SDK Triage Intake (What to Ask First)", a troubleshooting reference in the partner-built Zoom plugin for Claude.